An app must sign its connection before it joins the Zoom RTMS signaling WebSocket. Three values, separated by commas, form the message: client ID, meeting or session ID, and stream ID. The client secret serves as the key, the algorithm is HMAC-SHA256 and the output encoding is hex. The Zoom Plugin for Claude calls the result the RTMS signature and computes it with Node's `crypto` module:

```javascript
const message = `${clientId},${idValue},${streamId}`;
crypto.createHmac('sha256', clientSecret).update(message).digest('hex');
```